Producing a targeted status update with recommended next steps can take several stages: reading through a whole project's task history, spotting patterns in the work that is falling behind, and then writing the draft. Asana Chief Product Officer Arnab Bose cited this workflow as something an Asana AI Teammate does, and said, "That level of synthesis and judgment is what sets Claude apart." Asana launched AI Teammates on Claude Opus 4.6 and Claude Managed Agents.